Your bucket's key is created with your bucket, at the point where you create the bucket and roles for customer-owned storage on Claude Platform, and its job is to encrypt the bucket. It is not the key you attach to a workspace. That role belongs to the customer-managed key (CMEK), which you create in your key management service and which encrypts your data. In a workspace that uses both features, don't use the same key for the two purposes.